# Worked example: a missing export at Fairview in Claude for Manufacturing

Suppose the Fairview site already has an Operations Command Center, the live dashboard that the Claude for Manufacturing plugin's `morning-plant-pulse` skill publishes, and that an export for 31 August 2026 did not land.

**The key.** Production days go into the `pulse_days` collection, keyed `<site>_<YYYY-MM-DD>` and governed by `contracts/pulse-day-record.md`. This day's key is:

```
Fairview_2026-08-31
```

Nonconformance reports use the other collection, `ncrs`, whose keys take the form `<site>_<ncr_ref>`, as in `Fairview_NCR-2026-0141`, under `contracts/quality-register-record.md`.

**The incomplete day.** The plugin's "absent is not zero" rule applies. The skill stores the record with `data_complete: false`, and the trend leaves a gap rather than plotting a zero. Any metric it could not compute is null in the record and blank in the chart.

**The reply.** The user sees the record in the reply as the summary table from `replies.md`, showing the key and `data_complete` by those names, not as raw YAML. Every run does this, stored or not, so the numbers can be checked and a fallback run still shows what it would have written.

**The repair.** Back-fill, the storing of several past days at once, takes place only on the run that creates the dashboard. Subsequent runs write their own production day, so the next morning's run does not fill in 31 August. Re-running that earlier day does. History lives in the artifact's own database as one record per day or NCR, and each write is a `set` by key, so the re-run overwrites `Fairview_2026-08-31` and no second record appears. This overwrite behavior keeps the pulse idempotent.